**I figured building AI features into a product like Asana still took the company years and a big engineering group. Is that what happened?**

Not according to Eric Pelz, Head of Technology for AI at Asana. In Anthropic's customer story on Asana, he described work that the company had expected to take years getting done in weeks: "What's cool about AI now is doing things we thought would require years of engineering effort, in just a few weeks with a small team; it's catalyzed how fast we can build features to help our customers." The story, which covers Asana's use of Claude, says the partnership with Anthropic has accelerated Asana's AI capabilities.